During a product launch, one copywriter at a marketing agency needs more room to spend on Claude than her colleagues do, and only for a few weeks. Two other staff members have also asked for higher caps. The agency's administrator wants to make an exception for the copywriter, undo it afterward, and answer the other two separately.

The Claude Enterprise Admin API covers each step. An admin can set a per-user override, a spend limit that applies to one particular member, and can later clear it. So the administrator sets an override for the copywriter and clears it once the launch ends. Admins can also approve or deny increase requests, which are members' requests for a higher limit, so one colleague's request can be approved and the other's denied. These actions are available to Claude Enterprise organizations, using an Admin API key with the spend limits scopes.